Volunteers at a community choir need to drop into rehearsals from the choir's phone app. They never run the meeting; they just have its number and password. Diego, who maintains the app, wants the shortest correct sequence of calls.

For the Zoom Meeting SDK React Native wrapper, the Zoom plugin in Anthropic's knowledge-work-plugins repository (`partner-built/zoom-plugin`) gives the participant join flow as two steps:

```
initSDK(jwtToken)
joinMeeting(meetingNumber, password)
```

The first call passes `jwtToken`, a Meeting SDK JWT that handles SDK authorization. The second joins the meeting with its number and password. The ZAK token, which the wrapper uses for host start through `startMeeting`, does not appear in this flow. Diego still needs a server to produce the JWT, because the plugin says to generate tokens server-side only.